**Whose name is on the tickets, and did the customer get anything?**

Two questions come up when call notes and tickets are produced automatically: who appears as having filed the tickets, and whether anything goes out to the other party on the call. In Claude Academy's worked example with a customer call transcript, the customer received nothing and the tickets carried Claude's name. The product doing the work in that example was Claude Tag, Claude added to a channel as @Claude.